A language school's essay feedback app used to resend refused requests to another model itself. Now that it uses server-side fallback on the Claude API, the developer plans to delete the handover cleanup code.

That code should stay. With Resumable Messages (beta), the rules for the `fallback` block, which marks a handover, cover both routes. One is server-side fallback. The other is a retry: `stop_details.resumption` has type `available_on_other_model`, and within 5 minutes the app resends with `resumption.token` set, an allowed `model`, no `fallbacks`, and `messages` ending in all the turn's complete blocks.

After either route, the app does four things:

- It sends complete blocks back as received.
- It keeps the `resumption-2026-10-08` header on later requests.
- It never runs a tool call with no result before a `fallback` block in the same `assistant` message.
- It removes the earlier copy of restarted text from the display only.